`next_page` tells you when a list of Claude API user profiles filtered by `enforcement_status[]` is finished: the list ends when its value is `null`. That filter selects profiles by enforcement state, for example `restricted` or `banned`. Before the end, a response might hold fewer profiles than the `limit` you asked for, and it might hold none at all. Keep requesting pages for as long as `next_page` isn't `null`.